A team running a contract-drafting tool used to hold a live stream open for each Claude Managed Agents session. They switched to having Anthropic call their server, and copied over their old list of event names. Deliveries now arrive and verify, but no branch of the handler ever runs.

The cause is two separate namespaces. Events on the SSE (server-sent events) stream have names like `session.status_idle` and `span.outcome_evaluation_end`. Managed Agents webhooks carry their own values in `data.type`, such as `session.status_idled` and `session.outcome_evaluation_ended`. The spellings are close enough to miss in review, so SSE constants must not be reused in webhook handlers.

With the Python SDK, after `client.beta.webhooks.unwrap()` has returned the verified `event`, match on the webhook names:

```python
data = event.data
match data.type:
    case "session.status_idled":  # the SSE name is session.status_idle
        session = client.beta.sessions.retrieve(data.session_id)
        notify_user(session)
```

Here `notify_user` is the team's own function.